The Postiz plugin for Claude Code provides a suite of CLI (command-line interface) commands for social media automation. The commands serve three purposes named in its claude.com marketplace listing. They discover which social media accounts are connected, they create campaigns that run on multiple platforms, and they monitor how posts perform. The listing describes the set as "a full suite of CLI commands".